A poet finishes writing her rules for AI and wonders whether the effort changed anything. Perhaps she only put her original gut feelings into tidier language.

The reflection in the "Putting It All Together" lesson of Claude Academy's AI Fluency for Creative Work course gives her a way to check. It asks which single decision in her personal AI use policy would have been different, or absent, without the analysis behind it. The policy is the document in which she sets where AI fits in her practice, what she discloses and to whom, and when she will revisit it. The analysis is the course's flow from articulating her practice, through analyzing her work with the lenses, to applying Delegation and Diligence. She rereads the policy and picks out one decision that she would have made differently, or never made.